**Claude Code on an individual Pro, Max, or Ultra plan**

Claude Code is Anthropic's coding tool that gives access to Claude models directly in the terminal or a supported IDE. A developer can delegate complex coding tasks to it while keeping transparency and control over the work. For individual consumers, a Pro, Max, or Ultra subscription includes Claude Code alongside Claude on the web, desktop, and mobile apps. The two products serve different jobs: Claude handles writing, research, analysis, and similar tasks at work and at home, and Claude Code handles terminal-based coding workflows.